**Memo to a finance team: what to expect when a vendor's app asks to bill your Claude organization**

A vendor's app may ask your company to approve Linked billing, a beta feature of Claude Platform OAuth under which your Claude organization pays for the usage that the app bills to it. These points matter for budgeting.

*Who can say yes.* Only someone with the Admin or Billing role in the organization being linked can approve the app.

*The cap.* One approval screen, **Set a monthly spend limit**, asks for the app's spend cap, the most that the app can bill you each month. No amount is prefilled. The approver types a figure in whole US dollars, such as 300, or clicks **Continue without a limit** and confirms that choice.

*What "without a limit" means.* The button stores no new cap, which is different from removing one:

- If your organization saved a cap for this app earlier, that cap remains in force.
- If it never did, your default cap applies.
- If the vendor's app isn't live yet, separate rules for caps during testing apply.

For instance, a colleague capped the app at $300 in an earlier approval. A second approver who continues without a limit leaves the live app at $300.

*Notices from Anthropic.* Your Admin and Billing members receive an email when the connection is made, another when spend hits 80 percent of the app's cap ($240 of that $300), and one if your organization unlinks the app.

Because the feature is in beta, its behavior can change.